Priya runs IT for a design agency and wants to know whether staff use the GitHub connector mostly from chat or from Claude Code. Her report lists one row per connector, and no row says which Claude product the activity came from.

Get Connector Usage (`GET /v1/organizations/analytics/connectors`), a beta analytics endpoint for organizations on a Claude Enterprise plan, answers this, but only when asked. Each row has an optional `product` field that names the product that produced the row's activity, and the field is present only when the request grouped by `product`. Priya adds `group_by[]=product` and uses an API key with the `read:analytics` scope:

```bash
curl -g "https://api.anthropic.com/v1/organizations/analytics/connectors?date=2026-09-14&group_by[]=product" \
    -H 'anthropic-version: 2026-10-21' \
    -H "Authorization: Bearer $ANTHROPIC_API_KEY"
```

Without that grouping, a missing `product` field is expected behavior.